Before you test or publish an OAuth app from the Claude Console, check whether it offers anything beyond sign-in, because that can change the steps. In one special case, you use a separate test-and-publish procedure while still observing all the sign-in rules of Sign in with Claude (beta). The case is an app that also offers Linked billing.